A frontend developer who has never designed a database table worries that AI coding tools will cost her the job. Anthropic's 2026 Agentic Coding Trends Report argues for a different outcome: while agents handle more implementation work, engineers are becoming more "full-stack" in their capabilities rather than being replaced. Full-stack here means working across several layers of a system.

The report cites Anthropic's own research, which it says shows engineers can now work effectively across frontend, backend, databases and infrastructure, including areas where they may have previously lacked expertise. The mechanism is a division of labor. AI fills in knowledge gaps, and humans provide oversight and direction. On that account, the developer can take on database work with AI covering what she does not yet know, while she remains the one who directs and oversees it.